How your files are currently stored suggests the way to upload a custom Agent Skill to a Claude Platform workspace. An existing zip archive can be sent as it is. Loose files go up as individual file objects, each known by the name you attach, which cURL expresses with `;filename=` and the SDKs take as file name arguments. For a directory, pick the helper for your tool: Rust has `Upload::from_dir()`, the CLI has `ant apply`, and Python has `files_from_dir()`.